Every Priority Tier commitment on the Claude API names a specific model version as one of its terms. Its input tokens per minute, output tokens per minute, and duration are committed together with that version. A commitment made for Claude Opus 4.8 (`claude-opus-4-8`), for example, is a commitment for that particular model. Priority Tier, the tier in which requests are prioritized over all others, belongs to the legacy service tiers feature. Commitments are no longer sold, and organizations that hold one can use it through the contract end date.